Forking the repository and adapting it to one's own system is the route suggested to users of Anthropic's single agent loop kit, a starter kit for moving subagents toward one agent loop. Nobody monitors its issues or pull requests, and for that reason its README offers no guarantee that bugs will be fixed or feature requests implemented. The project comes AS IS, and its license is Apache-2.0.